A computing teacher has a student's JavaScript snippet that fails for no visible reason, and no development tools on the classroom laptop. She has seen Claude produce spreadsheets and wonders whether it can really run code too.

It can, because that is how code execution and file creation works. Claude has a private, sandboxed computing environment directly in claude.ai, where it writes and runs code such as Python or JavaScript. Documents, spreadsheets and slides are built there with common code packages.

The same environment serves other purposes, including data analysis, debugging code snippets and lighter tasks like creating GIFs. She pastes the snippet, asks Claude to run and debug it, and the work happens in an isolated container separate from her own system. On Free, Pro, Max and Ultra plans the feature is enabled by default under Settings > Capabilities.